Nadia's script matched Claude usage rows to her school district's staff directory by email and worked well until she switched to per-group totals, when it crashed on a missing address. She is calling List User Activity (`GET /v1/organizations/analytics/users`), which needs a Claude Enterprise plan and an API key with the `read:analytics` scope.

On a per-member row, the `user` object says who the row describes:

```json
{ "user": { "type": "user", "id": "user_...", "email_address": "teacher@example.com" } }
```

`type` is always `user`, `id` is a tagged identifier, and `email_address` is the member's address. On rows aggregated across users, such as those produced by `group_by[]=rbac_group_id`, `user` is null. Nadia's code must check for null before reading `email_address`.